**Q: I was poking around the application-data folder of Claude Desktop on third-party (3P) and found a file called `ant-did`. What is it, and does it have my name or email in it?**

The `ant-did` file holds a random identifier for the device and the OS user account. Claude Desktop generates it when the app first launches in 3P mode and writes it to that file in the application-data directory.

The identifier contains no name and no email address. It can still become associated with a person, though: if someone signs in to Claude or Claude Console from the app, Anthropic can link the identifier to that account or to the account's organization.